**Q: I assumed the Cognee Memory plugin only looks anything up when I run cognee-search myself. Is that how it works?**

No. In the Cognee Memory plugin for Claude Code, session memory is searched automatically on every prompt. That search happens via hooks, which are handlers that run at set events, so you don't have to request it. The cognee-search skill is for cases where you want a search done explicitly. The plugin's marketplace listing gives examples of those cases, including a search of the permanent knowledge graph and a search filtered by category. The data categories the plugin uses when storing information are user, project and agent.